**Boundary rule for the `mcp-name:` token**

The `mcp-name:` token, which the MCP Registry (in preview) reads from a PyPI or NuGet package README to verify ownership of a Model Context Protocol (MCP) server package, must be followed by a boundary. A newline, whitespace, an HTML tag or the comment close `-->` all count. It should sit on its own line or inside `<!-- … -->`. Trailing characters glued to it, such as the sentence-ending period in `…/database-query-mcp.`, prevent the match.

```markdown
<!-- mcp-name: io.github.username/database-query-mcp -->
```